A name like "Recall on escalated tickets" runs past 14 characters, so the full viewer of a `/claude-api build-eval` report would shorten it with an ellipsis in the legend. Better to show "Recall" and move the qualifier, along with any units or definition, into `metrics.md`. The short name is the metric's `label`. It is declared together with the metric id under `metrics` in `.claude/hillclimb/<flow>/_state.json`, which is how the report on a Claude app learns what columns it needs.